**Worked Example: Classifying One Adverse Event**

This hypothetical case applies the rules that the clinical-trial-protocol skill, from Anthropic's healthcare plugin (anthropics/healthcare), writes into the adverse event (AE) part of a protocol. A participant in a drug trial has a mild reaction after a dose, the reaction requires an unplanned hospitalization, and other causes cannot be ruled out.

**Severity.** The skill grades with CTCAE v5.0, the Common Terminology Criteria for Adverse Events. Grade 1 is mild (asymptomatic or mild, no intervention). Grade 2 is moderate, with minimal intervention indicated and instrumental activities of daily living (ADL) limited. Grade 3 is severe: medically significant, involving hospitalization or disabling, and limiting self-care ADL. Grade 4 is life-threatening with urgent intervention indicated, and Grade 5 is death related to the AE. Suppose the reaction is rated Grade 1.

**Seriousness.** The grade does not settle this question, because the skill treats severity and seriousness as different things. Its own example matches the case: a Grade 1 reaction requiring hospitalization is a serious adverse event (SAE).

**Relationship.** The investigator chooses among five levels. Not Related needs a clear explanation by other causes, Unlikely means alternatives are more likely, Probable means alternatives are less likely, and Definite needs a clear temporal relationship, a known pattern and no other explanation. Here the timing is reasonable but other factors are possible, which fits Possible. The investigator documents the rationale; the skill directs uncertain cases to "Possible" or "Probable."

**Reporting.** Possible counts as related, along with Probable and Definite, whereas Not Related and Unlikely are unrelated. If this SAE is also unexpected, expedited FDA reporting is required.

**Follow-up.** As an SAE, the event is followed until resolution or stabilization. AEs in general may also be closed on a determination that they are unlikely to resolve.